Priya maintains a billing service and keeps getting vague answers from Claude Code about a crashing invoice job. Her workaround has been longer prompts, with three paragraphs describing the architecture from memory and careful instructions about tone and thoroughness. The answers have not improved.

What she needs is context, and Claude Code lets her supply it directly. An `@file` reference points Claude at a specific file, an `@directory/` reference points it at a folder, and error or log output can be pasted straight into the prompt. Supplying relevant context this way is more effective than elaborate prompting.

Her new request is short:

```
The nightly invoice job crashes. See @jobs/invoice_run.py and @billing/
Here is the log output:
<paste the log lines here>
```

The same fix usually helps colleagues who say Claude Code hallucinated on their first try. That is typically a context problem, and re-running the original prompt with proper @-references tends to resolve it.